**Q: One prompt is simpler than three. Why would I split my Claude calls when I could combine all the instructions?**

The main reason is focus. When you give Claude one specific task at a time, it can concentrate on doing that task well. A single combined prompt makes it juggle multiple requirements simultaneously.

Splitting a job into sequential requests is called a chaining workflow. Take a tool that picks a topic, researches it and writes a video script. You could ask Claude for all three in one massive prompt. In a chain, one request covers only topic selection, the next covers only research, and the last covers only the script, so Claude stays on one aspect of the overall task each time.